# Building a model gateway in Go: one switch for the `Thinking` field

A gateway that forwards prompts to several Claude models through the Anthropic Go SDK needs thinking (Claude's internal reasoning) active on all of them. Two branches are enough.

```go
func enableThinking(params *anthropic.MessageNewParams, before46 bool) {
    if before46 {
        params.Thinking = anthropic.ThinkingConfigParamOfEnabled(4096)
        return
    }
    adaptive := anthropic.ThinkingConfigAdaptiveParam{}
    params.Thinking = anthropic.ThinkingConfigParamUnion{OfAdaptive: &adaptive}
}
```

**The budget branch** serves models that predate Opus 4.6 and Sonnet 4.6. Their thinking runs on a fixed token budget of at least 1024 that stays under `MaxTokens`, so the caller here must set `MaxTokens` above 4096.

**Why 4.6 goes to the adaptive side.** Opus 4.6 and Sonnet 4.6 have the budget form deprecated, though not removed. Adaptive thinking, where Claude picks when and how much to reason, is the right mode for both.

**What a wrong flag costs.** If `before46` is true for Fable 5/5.1/5.2, Mythos 5/5.1/5.2, Opus 4.7+ or Sonnet 5+, the call fails with a 400, since those models dropped budgets in favor of adaptive thinking. That includes Claude Opus 5.5, Claude Opus 5.6 and Claude Sonnet 5.6.

**Why the adaptive branch sets the field explicitly.** Silence means different things by model:

| Model | `Thinking` left unset |
|---|---|
| Opus 4.7, Opus 4.8 | no thinking |
| Claude Opus 5 | adaptive, on by default |
| Claude Opus 5.5, Claude Opus 5.6, Claude Sonnet 5.6 | always on |

For the last two rows the adaptive union matches an omitted field, so sending it does no harm. For the first row it is needed.